**Getting a skill to the engineers who need it**

How far a Claude Code skill should reach decides how it is delivered. To make the instructions available across the whole organization, distribute the skill through a plugin. To have them travel together with one codebase, commit the skill's folder, with its `SKILL.md` inside, to that repo under `.claude/skills/<name>/`, where `<name>` is replaced by the skill's name.